Omar runs a one-person print shop on the Claude Free plan. His inventory service offers an MCP (Model Context Protocol) server that accepts a fixed bearer token rather than an OAuth login. He keeps the token in a notes file and isn't sure where Claude should get it.

A request header on a custom connector is the place. When a server authenticates with an API key, bearer token or other fixed credential instead of OAuth, he adds it as a request header in Claude's **Add custom connector** dialog. Claude stores each header value securely and sends it on every request to the server. Claude doesn't show the value again after he saves.

Request headers are available on Free, Pro, Max, Ultra, Team and Enterprise plans. On the Free plan, Omar can add one custom connector.